**Frequently asked questions about labeling claude.ai projects for cost reports**

*Our accountants track spend by client-matter number. Can Claude Enterprise reports use those numbers?*

Yes, through project tags, a beta feature for Claude Enterprise organizations. A project tag is a label that your organization attaches to a claude.ai project, for example `cost_code` set to `CC-4410`. The labels carry codes that you already use, and reports group Claude Enterprise usage and cost by them. Charging spend back to a client-matter number, a cost center or another code is one of the needs the feature is built for.

*Do we have to label every project by hand?*

No. The Admin API lets your own systems set the tags. That helps when there are too many projects to tag manually in claude.ai, or when the codes live in another system and claude.ai should match it.

*Can we see a single figure for several related projects?*

Getting one total for a group of projects is another intended use. Give the projects the same tag value and group the report by that tag.

*If we change a project's code halfway through a month, where does the earlier usage go?*

Usage counts toward the value that the project had when the usage occurred. Work done while the project carried `CC-4410` stays under `CC-4410`, and work done after the change counts toward the new value.

*Is the Claude Tag API the way to manage these labels?*

It isn't, despite the similar name. The Claude Tag API changes Claude's settings in Slack, and those settings have no relation to project tags.